To have Claude plan a Zoom MCP workflow with the partner-built Zoom plugin, a user supplies an AI workflow or an MCP use case as the argument of a slash command. The skill's frontmatter signals the expected input with this line:

```text
argument-hint: "<AI workflow or MCP use case>"
```

The command that receives the argument is written `/setup-zoom-mcp $ARGUMENTS`, and it invokes the setup-zoom-mcp skill.